**Fixing an "image dimensions exceed the maximum image size" error**

A Claude Messages API response may be a 400 `invalid_request_error` with text like this one from a standard-tier model:

```text
messages.0.content.0: image dimensions 1920x1080 exceed the maximum image size of a model named on this request and would be downsized to 1456x819; scale the image to at most 1456x819 or set the image's oversized_image setting to "downsize"
```

Scale to the stated size and resend, since it is the largest aspect-preserving size that all named models accept. The rejection occurs because the image block's `transformations` field set `"oversized_image": "error"`.